**Matching the amount already spent is not enough**

If a Claude Managed Agents (beta) session has used exactly $3.00 at list rates, a cap of `"300"` cents is refused with a 400 error, as is anything lower. A cap of `"500"` ($5) clears the check, as in this Python update:

```python
updated_session = client.beta.sessions.update(
    session.id,
    budget={
        "type": "limit",
        "max_list_cost": {"amount": "500", "currency": "USD"},
    },
)
```

A paused session has usually spent a fraction more than its old cap, so compare against the reported `usage.list_cost`. The session budget's `max_list_cost` has to sit strictly above consumed list cost.